**Auto-reconnection pattern for Zoom Cobrowse**

An auto-reconnection pattern is the fix that the Zoom plugin's customer support co-browsing guide gives for one of its common issues: a session that disconnects on page refresh. The issue concerns Zoom Cobrowse, in which a support agent and a customer browse together in real time. The guide tells developers to implement the pattern and refers them to a separate Auto-Reconnection resource.